Frames from a Zoom participant's video reach a Windows app asynchronously, through the renderer delegate's `onRawDataFrameReceived()` callback, once the app has subscribed to that participant's stream. In the Zoom plugin's raw video capture guide, the app passes the participant's `userId` and the data type `RAW_DATA_TYPE_VIDEO`, and it stops if the result is anything other than `SDKERR_SUCCESS`. The call is `subscribe` on the renderer helper `videoHelper`.

```cpp
err = videoHelper->subscribe(userId, RAW_DATA_TYPE_VIDEO);
if (err != SDKERR_SUCCESS) return;
```